The Primary Owner at Lukas's insurance company has just handed him an Admin API key. Before writing any code, Lukas wants to confirm from a terminal that he can see employees' Claude caps and spending.

One read-only call to the Claude Enterprise Admin API does that. The API is in public beta for organizations on Enterprise plans with usage credits enabled, and the key needs the `read:spend_limits` scope. Lukas stores the key in an environment variable named `ANTHROPIC_ADMIN_KEY` and sends it in the `x-api-key` header:

```bash
curl "https://api.anthropic.com/v1/organizations/spend_limits/effective?limit=20" \
-H "x-api-key: $ANTHROPIC_ADMIN_KEY"
```

The command lists effective spend limits, meaning each current member's resolved cap and period-to-date spend, with up to 20 rows on the page. A missing header returns 401, and a key without the scope returns 403. The key should stay out of source control and never be shared publicly.